**Decision guide: user-driven or AI-assisted in `/pdf-viewer:fill-form`**

`/pdf-viewer:fill-form` is the interactive form-filling command of the PDF Viewer plugin in Anthropic's anthropics/knowledge-work-plugins repository on GitHub. It shows a fillable PDF in a live viewer so that the user gets visual feedback on every field, and it can be given a path or URL as an optional argument. The command describes two ways to work, and both start with `display_pdf`, the call that shows the document.

**Is the form simple and well labeled?** Use the user-driven approach. The command has Claude call `display_pdf` with this option:

```
elicit_form_inputs: true
```

The server detects the form fields and prompts the user for values. That prompt comes before the viewer opens, and the PDF is then displayed already filled.

**Is the form complex?** Use the AI-assisted approach.

**Are some of the fields unnamed?** This is also a case for the AI-assisted approach.

**Does Claude already have context for the values?** The command lists this as a third condition that favors the AI-assisted approach.

In the AI-assisted approach the first call is `display_pdf` without the elicit option. Claude is told to inspect the `formFields` that come back, which report four things about each field:

- its name
- its type
- the page it is on
- its bounding box

The opening call thus separates the two paths. With `elicit_form_inputs: true`, the user enters the values at the server's prompt. Without it, Claude begins from the field list and goes on to identify the fields, gather the values and fill them.